`/corporate-legal:integration-management` covers post-closing integration in the M&A module of Anthropic's Corporate Counsel Plugin. It provides a phased workplan organized around Day 1, Day 30, Day 90 and Day 180, and a Required Consents tracker that carries purchase agreement deadlines. It also handles contract assignment at scale, working from either a repository or a manual list, and produces weekly status reports.

```
/corporate-legal:integration-management
```